Joanna is opening a brow and wax studio next month. She has no client software yet and cannot tell which accounts she must have before a chat tool could help with her bookings. Beauty Salon CRM by MakeBox, a Claude plugin, has a component for this stage called `account-and-setup`. It answers questions about what the plugin needs in order to work, which comes down to three things: the MakeBox account, its plan, and a CRM (the system that holds clients and appointments). Its description says to use it when someone has no GoHighLevel or no CRM yet, or asks how to start or how to connect a location. Joanna matches the first case exactly. She can ask how to start, knowing the plugin works with either MakeBox CRM or her own GoHighLevel.